# Annotated Python: turning a local session message into readable lines

The function below formats one record from the `data` array that the Compliance API returns for a local session transcript (a session on a user's machine, readable by Claude Enterprise organizations). It uses only the Python standard library.

```python
import json

def render(msg):
    if msg["provenance"] == {"type": "synthetic_marker"}:
        return ["-- marker: " + msg["content"][0]["text"]]      # (1)
    lines = []
    for b in msg["content"]:
        flag = " [truncated]" if b["truncated"] else ""         # (2)
        if b["type"] == "text":
            lines.append(f'{msg["role"]}: {b["text"]}{flag}')   # (3)
        elif b["type"] == "tool_use":
            args = b["input"] if b["truncated"] else json.loads(b["input"])  # (4)
            lines.append(f'call {b["id"]} {b["name"]} {args}{flag}')
        elif b["type"] == "tool_result":
            body = "\n".join(e["text"] for e in b["content"])   # (5)
            lines.append(f'result {b["tool_use_id"]} error={b["is_error"]}: {body}{flag}')
    return lines
```

1. A record such as `[system prompt content not shown]` has `role: "user"` and `model: null`, like a real prompt. Its `provenance` of `{"type": "synthetic_marker"}` sets it apart. In a plain exchange, ordinary messages have `provenance: null`, and assistant turns name the serving model, for example `claude-opus-5-6`.
2. Placeholders come with `truncated: true`. An image, PDF, or other binary or structured block turns into text of the form `[<block type> content not shown]`. Non-text items in a tool result collapse into a single `[N non-text item(s) not shown]` entry.
3. The label prints the role, never "typed by user". Project instruction files like `CLAUDE.md` arrive as ordinary user-role content, and skill content that the client sent as message content looks the same as any other user text.
4. A `tool_use` block sits in an assistant message, and its `input` is a JSON-encoded string. The code defensively skips parsing when the block is truncated.
5. A `tool_result` block sits in a user-role message and carries `tool_use_id`, `name`, `is_error`, `truncated`, and a `content` array of `text` entries.